Talking points before the first call and follow-up emails after the last one are what Jared Sires of Anthropic gets from a pair of Claude skills he built for sales work. The evening one drafts follow-ups from meeting notes and Google Docs. The morning one checks his calendar, searches the web on the people he will meet, and reaches Google Calendar and CRM data by way of Model Context Protocol (MCP) servers. Anthropic's June 5, 2026 profile calls the morning skill daily brief and the evening skill daily recap.